**Q: Nobody on my team set an effort level on our agent. What will Terraform show for it, and what levels exist?**

Terraform will still show a level. In the Anthropic Terraform provider's `anthropic_beta_agent` data source, `model.effort` describes how hard Claude works on each inference call for a Claude Managed Agents agent, and it is always present. When no effort was supplied, it is resolved to the per-model default at save time, so the level you see depends on the agent's model. The five possibilities are `low`, `medium`, `high`, `xhigh` and `max`. Each level is exposed as its own nested attribute, such as `model.effort.high` or `model.effort.xhigh`, and none of those has fields inside it.